The highest value that a caller can give when limiting a listing of Managed Agents thread events in the Claude API is 1000. That ceiling applies to the int32 query parameter `limit`, which can be left out entirely. It belongs to the beta List Session Thread Events endpoint, and a request at the maximum looks like this:

```
GET /v1/sessions/{session_id}/threads/{thread_id}/events?limit=1000
```